**Why the Claude Approvals check stays in progress**

A **Claude Approvals** check that remains in progress may be waiting for a classifier that an override reads in its `if`, for example `"claude/code_review = pass"`. An override is a conditional verdict on a rule in `.claude/approvals.yml`. The wait can end sooner if existing approvals satisfy all the verdicts the rule might still choose. That shortcut is unavailable when `reviewers` appears in the classifier's `tools`, and a classifier like that belongs only under `advisory` when a subdirectory has a policy file. After a single classifier is rerun, the previous answer can stand in until the fresh one lands.